To tell a sub-agent who it is and how to do its job, Anthropic's Agent SDK workshop (anthropics/agent-sdk-workshop, Python) has you write a system prompt from the sub-agent's viewpoint, not the main agent's. The translator example opens its system prompt with these words:

```python
"You are a professional translator. You will receive text "
"and a target language."
```

This text goes in the `prompt` field of the sub-agent's `AgentDefinition`. It is separate from `description`, which tells the main agent when to delegate.